For a pottery studio's class-booking site, the only details that matter are a student's name for the roster and an address for reminders. The developer reasons that asking for just those two permissions at Claude account login is tidiest, and writes `email profile`.

That request lacks the piece that the other two depend on. In signing in with Claude, currently a Beta Service, scopes are the permissions an app requests, and three of them concern identity:

- `openid` produces the ID token, which identifies the person who signed in.
- `email` adds the person's email address to that ID token, and needs `openid`.
- `profile` adds the person's name to that ID token, and needs `openid`.

Because the name and address travel inside the ID token, the studio's authorization request should set `scope` to all three:

```text
openid email profile
```